**Uploading a document and asking Claude about it in PHP**

The Claude Files API stores a file once and gives back an ID that a message can point to. The feature has left beta. In the Anthropic PHP SDK it lives at `$client->files`, and calls to it carry no beta header. This form of access depends on SDK version 0.43.0 or later, so check the installed version first.

Step one is the upload. Import `Anthropic\Core\FileParam`, open the local file, and wrap the handle with `FileParam::fromResource()`, giving it a content type. Step two is the message. Its user content holds a `document` block whose source has type `file`, next to a `text` block with the instruction.

```php
use Anthropic\Core\FileParam;

$file = $client->files->upload(
    file: FileParam::fromResource(fopen('upload_me.txt', 'r'), contentType: 'text/plain'),
);

$message = $client->messages->create(
    model: 'claude-opus-5-6',
    maxTokens: 1024,
    messages: [['role' => 'user', 'content' => [
        ['type' => 'document', 'source' => ['type' => 'file', 'fileID' => $file->id]],
        ['type' => 'text', 'text' => 'Summarize this document.'],
    ]]],
);
```

The object returned by `upload()` exposes the identifier as `$file->id`. That value goes under the key `fileID` inside the `source` array, spelled in camel case with a capital `ID`. The message names the uploaded document by this identifier, and the text block tells `claude-opus-5-6` what to do with it.